A code-review bot scores each piece of Claude's past reasoning for relevance, drops the low scorers wherever they fall, and restores them later if the topic returns. Since this filter shipped, long reviews have been losing reasoning that the filter meant to keep.

Both halves of the filter conflict with preserved thinking on the Claude API, which verifies thinking blocks when they are replayed. Removing a thinking block from the middle of the history invalidates every thinking block after it. Putting a removed block back invalidates the blocks that were produced while it was gone. The supported ways to trim are from the start (oldest first), from the end, or everything, with the kept blocks forming an unbroken run of the original sequence. The developer should replace relevance scoring with one of those patterns and treat each removal as permanent for that conversation.